**I've worked with plenty of engineering firms that custom-build everything. My understanding is that Blank Metal prefers clients to use what Claude already offers and builds bespoke tools only when that falls short. Is that right?**

Yes, that matches how Elli Rader, Blank Metal's Chief Revenue Officer, described the approach in a Claude customer Q&A. Rader said the AI-native engineering firm pays particular attention to what comes off the shelf from Claude and digs deep into what needs deep customization. The stated goal has two parts. One is helping clients effectively use what they can "without having to build and maintain a lot themselves." The other applies when off-the-shelf isn't enough: Blank Metal then helps clients build tools and products that are hyper-specific to their unique needs.